**How to confirm that a Claude model can use the code execution tool**

Before sending a Claude API request that includes the code execution tool (the sandbox where Claude runs Bash commands and edits files), you can verify model support through the Models API.

**Step 1: read the right field.** The value that answers "does this model accept the tool?" is `capabilities.server_tools.code_execution.supported`.

**Step 2: skip the lookalike.** The top-level `capabilities.code_execution` value answers another question: whether code running inside the tool can call the other tools in your request, as programmatic tool calling does.

**Step 3: compare with the supported models.** They are:

- Fable: `claude-fable-5-2`, `claude-fable-5-1`, `claude-fable-5`
- Mythos: `claude-mythos-5-2`, `claude-mythos-5-1`, `claude-mythos-5`, `claude-mythos-preview`
- Opus: `claude-opus-5-6`, `claude-opus-5-5`, `claude-opus-5`, `claude-opus-4-8`, `claude-opus-4-7`, `claude-opus-4-6`, `claude-opus-4-5-20251101`
- Sonnet: `claude-sonnet-5-6`, `claude-sonnet-5-5`, `claude-sonnet-5`, `claude-sonnet-4-6`
- Haiku: `claude-haiku-5-5`, `claude-haiku-4-5-20251001`

Claude Haiku 4.5 shows why the two questions differ. It is a supported model and takes every current tool type, yet programmatic tool calling is not available on it.

**Step 4: check the platform.** The tool is stable on the Claude API, Claude Platform on AWS, Claude Models on Google Cloud (Anthropic managed) and Microsoft Foundry (hosted on Anthropic). Claude Mythos Preview has its own listing: for that model, code execution is supported on the Claude API and Microsoft Foundry.

**Step 5: revisit the tool version.** When the model is new to your integration, remember that older tool versions carry no promise of staying compatible with newer models, and choose the most recent version your integration supports.